A soccer coach talks tactics with an app before kickoff, pockets the phone for a 45-minute half, and returns at the break. The app's developer has been pinging the model throughout the half so that the long squad briefing stays cheap to reuse.

For gaps this long, the 1-hour prompt cache was the better buy in Anthropic's measurements. With 45-minute pauses, a 5-issue triage session on Claude Fable 5.1 cost $0.59 USD with the 1-hour cache and $0.71 USD with keep-alive requests, which are `max_tokens: 0` re-sends every 4 minutes. Claude Fable 5.2 cost $0.53 USD and $0.65 USD. The 5-minute cache with no pings was far behind, at $1.68 USD and $1.43 USD.

Those keep-alive averages exclude sessions that lost keep-alive requests, and the 1-hour cache still won. The developer should drop the pings and choose the 1-hour duration.